`client.beta.skills` sends the `skills-2025-10-02` beta header by itself on older Claude SDK releases, even when the caller passes no beta names. A Skills API migration can keep this namespace only on these releases or later, where the header is no longer sent:

- Python SDK 1.2.0
- TypeScript SDK 0.122.0
- Go SDK 1.68.0
- Java SDK 2.59.0
- PHP SDK 0.45.0
- Ruby SDK 1.67.0
- C# SDK 12.44.0

The other route is to call the non-beta namespace, `client.skills`.